System prompt interpolation, meaning the insertion of changing values into the `system` text of a Claude API request, works against prompt caching. Typical offenders are "current date: X", "mode: Y" and "user name: Z". The system prompt sits at the front of the cached prefix, so each new value invalidates everything downstream, the conversation history included. This Python line shows the pattern to avoid:

```python
system = f"You are a travel assistant. user name: {name}"  # breaks the cached prefix
```

Such details belong later, in `messages`.